**Q: Last I checked, returning `ask` from a `PreToolUse` hook just made Claude Desktop on 3P refuse file operations. Is that still how it works?**

That was the behavior of versions before 20.10192.0, which refuse the step without asking the user. In Claude Desktop 20.10192.0 or later, when a `PreToolUse` hook returns `ask` for one of Claude's file tools in the Claude tab, the user gets an approval prompt that includes the hook's reason.

One exception remains: when a scheduled task runs at its scheduled time, Claude Desktop still refuses the step. If you see a refusal with no prompt, check the installed version and whether the step came from a scheduled run.